**Q: I've been writing Claude Code plugin commands as Markdown files in `commands/`. I assume the `skills/` version gets loaded differently and behaves differently, right?**

No. The example-command skill in Anthropic's anthropics/claude-plugins-official repository says that a user-invoked slash command written as `skills/<name>/SKILL.md` is functionally identical to the legacy `commands/example-command.md` format. In its words, "both are loaded the same way; only the file layout differs." The example-plugin keeps one file of each kind:

```
skills/example-command/SKILL.md    # user-invoked skill (slash command)
commands/example-command.md        # legacy slash command format
```

The plugin's README calls the `commands/*.md` layout legacy and recommends the `skills/` directory format for new plugins, retaining the older file as a reference for the legacy layout.